Rafael is a paralegal in a retailer's legal department. In one morning he needs to dig up an old supplier agreement, check on a request that a colleague filed last week, and answer a hard question about several contracts at once. He would like to handle all three from a single conversation.

The Chamelio connector for Claude covers those three kinds of work. Chamelio is a platform for in-house legal teams, and its connector lets Claude search the team's contract repository, track and start legal requests, and hand complex questions to Chamelio's AI legal agent. Rafael can ask Claude to find the supplier agreement, then ask where the colleague's request stands. For the hard question, Claude can pass it to the Chamelio agent. Each of these steps runs as Rafael's own signed-in Chamelio user.